**`workflow.name`**

`workflow.name` is an attribute on Claude Code's OpenTelemetry events that holds a workflow's name, which is its script's `meta.name`. It is emitted alongside `workflow.run_id`, the identifier of a Workflow tool run. Built-in workflow names appear verbatim when the run executes the unmodified built-in script. User-authored names, including those of edited copies of built-in scripts, are replaced with `custom` unless `OTEL_LOG_TOOL_DETAILS=1` is set.

```bash
export OTEL_LOG_TOOL_DETAILS=1
```